A systems architect moving a service to Rust is pleased that no files in her codebase depend on each other in a loop. She has sketched how the files will be grouped in the new language and asks whether the ordering work is finished.

According to the Claude Code Migration Kit's prompt `prompts/01-dependency-map.md`, one more check remains. After computing the file-level order and cycles, Claude condenses the graph to the target's crate, package or module boundaries and checks for cycles again. The prompt gives its reason directly: "a clean file graph does not mean a clean partition, and the partition is the level the compiler enforces." The partition here is the grouping of files into those units. The architect's report at the end of the step will show the cycle list at both granularities.